**Q: I've never written a query language before. How is Canopy supposed to turn a typed filter into a list of matching issues?**

The Canopy build plan, a specification for a JIRA-like app in Anthropic's archived `riv2025-long-horizon-coding-agent-demo` repository, lays out three steps. First the query string is tokenized, meaning split into tokens. Those tokens are then parsed into an abstract syntax tree (AST), and the AST is evaluated against issue objects.

The parser has to handle field comparisons, AND/OR/NOT and parentheses. It also has to parse dates in two forms: relative ones such as `-7d` and `today`, and absolute dates. For the implementation, the plan leaves a choice, suggesting either a parsing library or a simple recursive descent parser written for the job.